Full Lambda handlers, the frontend and the tests all come after a successful infrastructure deployment in Anthropic's archived riv2025-long-horizon-coding-agent-demo. The coding agent holds off after Phase 2a and keeps checking an SSM parameter for `status=succeeded`. That parameter is `deploy-state`, and it also supplies the `ApiUrl` value that the agent reads before writing complete handlers in Phase 2b. The full frontend follows in Phase 3, with `VITE_API_URL` placed in a new `frontend/.env` file. Testing comes last as Phase 4, where Playwright covers the frontend and `backend-verify.cjs` covers the backend.